Which edits will be noticed? A developer of a recycling-sorting helper keeps her grading rubric in a separate file and wants changes to it flagged while `/claude-api hillclimb` iterates on her Claude-powered app against a fixed eval.

The eval scaffold's harness-integrity gate detects changes by hashing a defined set of files. The hash covers the runner itself, any lockfile beside the runner or in the directory it is run from, and the files listed in `_state.json.harness_paths`. If the hash differs from the one last recorded with `--approve-harness`, the runner exits 2.

Several things stay outside the hash: `node_modules/`, interpreter versions, SDK versions, and any other file not listed in `harness_paths`. Her rubric file is covered only once it is listed there, and an upgraded interpreter or SDK version would pass without notice.